**Sorting Anthropic's storage roles by KMS permission**

An engineer auditing use of a KMS key can group the roles for Enterprise Frontier Safeguards (EFS) customer-owned storage on Amazon S3 by what each may call. EFS is in beta, and customer-owned storage places a workspace's Sealed Safety Data in a bucket you own. Seven IAM roles give Anthropic access, one kind of work per role. Their names follow `anthropic-efs-<RoleDigest>-<ending>`, with a 20-character `RoleDigest` that belongs to the particular setup.

| Permissions on the bucket's key | Role endings |
| --- | --- |
| None | `media-erasure` |
| `kms:Decrypt` | `read` |
| `kms:GenerateDataKey`, `kms:Decrypt` | `ingest`, `maintenance`, `transcripts`, `review` |
| `kms:GenerateDataKey`, `kms:Decrypt`, `kms:DescribeKey` | `verify` |

The role with no key access, `media-erasure`, has the narrowest job: it lists `media/` and permanently deletes object versions there. One row down, `read` reads and lists `slab/`, `media/`, and `slab-manifest/`. Its writing counterpart is `ingest`, which puts Sealed Safety Data under `slab/` and `media/`.

`kms:DescribeKey` shows up once. The `verify` role uses `verify/` for test objects, where it writes, reads, and deletes them and their versions and lists object versions. It also reads the bucket's configuration, can list `inventory/`, and can read the inventory report manifests stored there.

Key permissions alone don't tell you what a role can see. The `transcripts` role has `kms:Decrypt`, yet it can't read a Transcript. It writes Transcripts under `transcripts/`, and it can list their versions and delete them permanently.